**Questions and answers: Claude Code settings that affect token use**

Lydia Hallie's article "Maximizing the value of your Claude Code sessions", dated August 14, 2026, mentions several adjustable defaults. Four of them are covered here.

*How long does the prompt cache last, and can that be changed?*
The prompt cache lets the server reuse the already-processed start of a conversation. It expires an hour after the last turn on a subscription and five minutes after it on an API key. This setting extends the API key case to an hour:

```
ENABLE_PROMPT_CACHING_1H=1
```

Returning after expiry means the next turn processes the whole conversation again.

*At what size does command output stop being added in full?*
The threshold is 30,000 characters. Beyond it, Claude Code saves the output to a file and places a short preview and the path in the conversation. `BASH_MAX_OUTPUT_LENGTH` adjusts the limit. Hallie considers very large outputs fine for this reason and locates the problem in output below the line, such as 400 passing tests printed individually, which then ride along on every remaining turn.

*Can the auto-compact point be moved on a 1M model?*
Yes. For users who would rather have the auto-compact safety net where it used to be, one command puts it back, provided Claude Code is v2.1.221 or later:

```
/autocompact 200k
```

*Which model does a subagent use?*
A subagent, which handles a delegated job in its own context window, runs on the main session's model unless its own definition names another. For a noisy job handed off over and over, Hallie recommends a dedicated subagent definition with this line, or with `sonnet` in its place:

```
model: haiku
```